**Opting into an Anthropic API beta from Claude Code**

Trying an Anthropic API beta that Claude Code does not yet support natively means adding values to the `anthropic-beta` header, beyond the ones Claude Code sends on its own for what it needs. The `--betas` flag is limited to API key authentication, which leaves out someone signed in with a claude.ai subscription. An environment variable covers that case as well: `ANTHROPIC_BETAS`, which accepts the extra header values separated by commas.